**Who decides whether an iteration passes in a Claude Managed Agents outcome, and what does the agent learn when it falls short?**

A separate grader makes that call. An outcome is the Managed Agents (beta) mode in which a session works toward a deliverable defined by your rubric, a Markdown list of criteria. The grader runs in an independent context window, apart from the agent that produced the work, and scores every iteration against that rubric. What goes back to the agent is the gap on each criterion. If a CSV satisfies four criteria but lacks the numeric `price` column that the fifth one demands, the agent receives that specific gap and can address it in its next revision.